An IT administrator at a logistics company wrote one script to push corrected files to every plugin that employees use in claude.ai. It works for the company's route-planning plugin but cannot update the spreadsheet helper that a dispatcher owns. Both plugins are in `manual` marketplaces, as opposed to marketplaces synchronized from Git.

Ownership explains the difference. The Plugins API on Claude Platform accepts a new version by upload for an organization-owned plugin in a `manual` marketplace. A member-owned plugin in a `manual` marketplace gets new versions only from its owner, in claude.ai, and the API cannot upload to it. The dispatcher must store that fix personally.

Uploads to the route-planning plugin carry a risk. If it is not pinned (setting `served_version_id` to a chosen version pins it), members can lose the plugin after the upload because of the content scan.